**Porting note: moving an IP allowlist script from the Python SDK to plain HTTP**

A Claude Console team reads and replaces its IP allowlist (the address ranges its organization admits) with the Anthropic Python SDK, and wants to reimplement the job with a generic HTTP client. The Admin API endpoints involved are in beta. Three things need attention.

**Routes.**

| Python SDK call | HTTP request |
| --- | --- |
| `client.beta.organization.ip_allowlist.retrieve()` | `GET /v1/organizations/ip_allowlist` |
| `client.beta.organization.ip_allowlist.update(...)` | `POST /v1/organizations/ip_allowlist` |

**Headers.** Reads and writes alike must include the `anthropic-version` header and this beta header:

```text
anthropic-beta: admin-ip-allowlist-2026-10-22
```

The original script never set the beta header, because the SDK sends it automatically, as the `ant` CLI does. The HTTP version has to add it to every request.

**Credentials.** The SDK and the `ant` CLI pick up an access token from `ANTHROPIC_AUTH_TOKEN` or a key from `ANTHROPIC_API_KEY`, and they prefer the key when both exist. Check the old job's environment to learn which one it was really sending. Any script that stays on the SDK or CLI and should use a token needs `ANTHROPIC_API_KEY` unset.

The choice matters because reads and writes differ in a Claude Console organization. Reading accepts several Admin API credentials:

- an access token with the `org:admin` scope
- a Console Admin API key
- a personal key or service account key, provided it has no workspace scope and the linked account holds the admin role

Replacing the list calls for an access token, so the ported `POST` should authenticate with one.